**Q: I assumed a tabular review from Anthropic's corporate-legal plugin comes out as a single grid on one tab. Is that so?**

No, the workbook has four sheets. The Excel Output Spec of the tabular-review skill, in anthropics/claude-for-legal, defines them in this order:

1. `Review` is the main grid, with one row per document.
2. `Flags` is the verification work queue, listing the cells marked `unclear` or `needs_review`.
3. `_schema` holds the column definitions.
4. `_summary` holds the counts, the run date and the verification reminder text.

The grid you had in mind is only the first of these, and the spec tells Claude not to write the table without `_schema` and `_summary`.